A developer generates several slide decks, dislikes the cream backgrounds, and adds "make it clean and minimal" to the prompt. The decks that follow tend to settle on another fixed palette, so the hoped-for range of designs does not appear. Writing "don't use cream" tends to end the same way. The cause is the persistence of the default house style in Claude Opus 4.8: under generic instructions, this model tends to swap one fixed palette for another.